Olu's company keeps its internal Claude Code add-ons in a catalog repository. Writing a workflow that installs one of them, he reaches the part after the `@` sign and is about to type the last segment of the repository's URL, assuming that is what identifies the catalog.

In the Claude Code GitHub Action, the `plugins` input takes the form `plugin-name@marketplace-name`. A marketplace is the catalog that plugins are installed from, and its name comes from the marketplace's own manifest, not from its repository URL. Olu should read the name in his marketplace's manifest and use that. The URL belongs in the separate `plugin_marketplaces` input. A working pair for the `code-review` plugin:

```yaml
plugin_marketplaces: "https://github.com/anthropics/claude-plugins-official.git"
plugins: "code-review@claude-plugins-official"
```